The **Trusted organizations for sandboxes** list, on the Security page of the Claude Console, lets API keys and access tokens from the listed organizations work in `limited` cloud sandboxes of Claude Managed Agents (beta). The six main migration steps don't remove those keys. A later, separate cleanup should: relocate the Claude API calls that still use them to somewhere outside the sandbox, and delete the keys from it. Keys of the organization that runs the session get identical treatment. Claude Code routine tokens fall outside this pattern, because the main steps already handle them as another organization's keys even when their owner is trusted.